Months ago, Omar let one Claude Code machine sign up with Anthropic on its own because a helper script read the session token. The script is retired now. He deleted the setting from his config file and wonders whether the job is finished.

It isn't yet. To switch a Claude Code self-hosted runner back to registering through the self-hosted Agent Proxy, he must remove the flag or variable he set and also replace the runner. The setting is whichever one he used: `--no-agent-proxy-session-tokens`, `SELF_HOSTED_RUNNER_NO_AGENT_PROXY_SESSION_TOKENS`, or `SELF_HOSTED_RUNNER_SKIP_AGENT_PROXY_CHECK`.

Until the old runner exits, it keeps its tokens that also work without the proxy. A replacement runner that has the proxy's address registers through the proxy by default. Closing the direct Anthropic API access that Omar opened earlier is a separate step, handled through the runner egress rule.